Anthropic's /kb-article skill, part of the customer-support plugin, ends its knowledge base (KB) writing best practices with two points about monitoring. One is to track what is missing, because every ticket that could have been a KB article is a content gap. The other is to measure impact: articles that don't get traffic or don't reduce tickets need to be improved or retired.